**When the session's machine stops during a Slack task**

Each Slack thread where Claude Tag works has a session running on a machine, called the sandbox. If that machine stops partway through a turn, the step in progress may never complete. Claude tells you so in the thread with a disconnect message, which you can recognize by its first words: "I lost my connection" or "I got disconnected partway through and may not have finished". Don't assume the interrupted step finished once either wording shows up.